While designing a note-drafting service in his company's HIPAA-ready API organization, Devon keeps a checklist of what he wants: cheaper reuse of a long prompt, replies in a fixed format, recall across sessions, online lookups, shell commands and file edits. He needs to know which items his company's Business Associate Agreement (BAA) with Anthropic includes.

The Messages API on Claude Platform is an Eligible Service under the BAA, and six of its features are covered: prompt caching, structured outputs, memory, web search, the bash tool and the text editor tool. That coverage holds under versions of the BAA accepted after 4/1/26. The list is closed, so any Messages API feature not on it is not covered. To use the first-party API with PHI, the Primary Owner signs the BAA and then contacts their Anthropic contact or the Sales team to get this turned on.